# Checklist: following a Claude Science server job from your phone

You can start a long Claude Science job on a connected server, lab machine, or cluster, then open that same chat in the Claude mobile app and ask Claude for its status. The app may ask you to confirm it's you or to sign in again. Work through the items that match your connection.

**Keep the connection alive**

- Remote control: the machine has to remain connected. On Linux, answer yes when setup asks to keep it running.
- SSH: your own computer must stay awake, with the Claude desktop app open.

**Organization settings for SSH on Team and Enterprise plans**

- **Computer access**, in **Organization settings > Capabilities**, is left on. Members rely on it to use **Add compute** for chats and to reach SSH machines from a phone or the web.
- Claude Code's **Desktop** setting is left on, because SSH needs it.
- **Members' computers** is on if the job runs Claude Science code over SSH. Plain shell commands work without it.
- The host is permitted, since an organization can restrict which hosts members connect to.

**Your role, if your Enterprise organization uses custom roles**

- For remote control, the role has **Claude Code**, **Claude Code cloud sessions**, **Claude Code remote control**, and **Computer access**.
- For SSH, the role has **Claude Code** and **Computer access** to use **Add compute**, and **Local code execution** to run Claude Science code. It also needs **Connect to SSH hosts** if your organization had the standalone Claude Science app turned on.